While reviewing activity, a DevOps engineer at a game studio sees that Claude, working from a Slack channel, read an S3 object in a contractor's AWS account. He wants Claude kept to the studio's own resources.

With an AWS role connected through Claude Tag's federated agent access, Claude can reach a resource in another AWS account whenever the role's permissions policy and that resource's policy both allow it. Allowing a regional host such as `s3.us-east-1.amazonaws.com` doesn't prevent this, since that host serves all AWS customers.

To keep the role inside his organization, he names the studio's own resources in the role's policy or adds an `aws:ResourceOrgID` condition. For S3, he can also narrow the connection's **Allowed AWS hosts** to the bucket's own host, in the form `example-reports.s3.us-west-2.amazonaws.com`.